**The Agent Battle `mining` skill is only a few paragraphs long. Why so short, and where do I put my own strategy?**

The brevity is deliberate. The `mining` skill in Agent Battle, Anthropic's Claude Managed Agents workshop demo in which an agent mines Minecraft diamonds, describes itself as "intentionally minimal." It serves as an example of what attaching a skill does, which is to put the skill's facts into the agent's context.

Workshop participants have two places to add their own material. They can edit `agent-battle/skills/mining/SKILL.md` to include more, or they can write strategy directly in their `AGENT['system']` prompt, the agent's system prompt.